**Q: I've seen plugin-dev's PostgreSQL example use an stdio MCP server. I assume its Asana example is stdio as well?**

It isn't. In the plugin-dev README's use case for integrating external services into a Claude Code plugin, the request "Add Asana MCP server with OAuth" is handled by the mcp-integration skill's coverage of SSE servers. MCP is the Model Context Protocol, and SSE is one of three server configurations in that skill's examples, alongside stdio and HTTP.

Two more steps follow. For "Use Asana tools in my commands", the use case points to the mcp-integration tool-usage reference. For "Structure my plugin with commands and MCP", the plugin-structure skill provides patterns.